**Browser toolset and computer toolset: beta status**

Browser toolset and computer toolset are two classes, each shipped in both the Python and TypeScript SDKs for the Claude API. The browser class runs the browser use tool, through which Claude navigates, reads and interacts with webpages. The computer class runs the computer use tool, through which Claude receives desktop screenshots and works the mouse and keyboard. Both classes are in beta, they are available on select models only, and they are used with the Messages API. The developer supplies the driver that operates the browser or desktop.